**I'd like session transcripts from Claude Managed Agents to sit in a database that my team operates. Which hosting option does that?**

Self-hosted Managed Agents, where you run the server, its database, and the sandboxes. There you store each session's transcript (its history) yourself.

Self-hosted sandboxes won't do it, despite the similar name. With that option you host only the sandboxes, and Anthropic runs the rest and stores transcripts until you delete them. Legacy zero data retention (Legacy ZDR) doesn't cover those transcripts.

Storing transcripts yourself doesn't keep the conversation inside your network, because model calls still carry it to your inference provider, the service that answers them.